**Briefing: variant v1 of the support-desk "as-tool" run**

*Subject.* The repository anthropics/single-agent-loop-kit keeps a second real run of its support-desk example under `examples/support-desk/example-run/as-tool/`. Claude Code did the work from the runbook prompt, and variant v1 of that run tested a single change.

*The change.* In v1, the `diagnostics` subagent is called as a tool, `diagnose_device`, and hands back a structured result that is checked. This corresponds to step 4 of the single-agent-loop skill.

*Who decided.* The person running the session chose the change. It stood as item 4 on the worklist and was taken first. The work lives on branch `as-tool-diagnostics` at commit 52251d4, and it was compared with the `baseline` variant at commit 0610370.

*What was left alone.* The subagent's own prompt, `app/prompts/diagnostics.md`, was not edited. The old delegate route, by which the router delegated to `diagnostics`, still worked in code after the change and remained intact on `main`.

*How it was evaluated.* The evaluation used claude-opus-5 on 2026-10-09, from 13:50 to 14:06 UTC, and finished with 0 harness errors. The command was:

```
python3 evals/run_eval.py --variant v1 --reps 2
```

That is two repetitions of every task. The eval had seventeen tasks at the time, t01 to t17, and the run is scored on those seventeen.

*Reading order.* The example's README advises reading this run after your own audit, because the plan stored with it gives away the verdicts.